**Q: While our Google Workspace sign-in was mismatched, a few employees accidentally made free Claude accounts. How do I stop that happening again, and what about the existing ones?**

Enable "Restrict organization creation" in your Claude organization's Identity and access settings. It prevents people who aren't yet provisioned from accidentally creating free personal accounts, and blocked people see a clear error rather than landing on a personal account. For the rogue free accounts created before the restriction was on, contact Claude's Support team to have them removed. This situation follows an email mismatch between SCIM provisioning and SAML single sign-on, which affects Enterprise plans and Console organizations that use SCIM provisioning.